**Delegating code review or documentation generation in Claude Code**

Reviewing code and generating documentation are two jobs that a Claude Code user can hand off so that the work happens outside the main context window. Each can be given to an isolated assistant created for that workflow, which a user obtains by asking Claude to write it. Claude Code calls such an assistant a custom subagent.